**Q: I want to quote the $0.71 keep-alive cost from Anthropic's Claude Fable 5.1 cache test. Any caveat I should attach?**

Yes: that number assumes resends. It is the mean cost per 5-issue triage session with 45-minute pauses, measured August 26, 2026, with keep-alive requests (`max_tokens: 0` on the unchanged prefix) holding the 5-minute prompt cache open. It came from six sessions that sent any refused keep-alive request again within two seconds.

Three other sessions sent each keep-alive request just once. They lost requests to rate-limit refusals, and Anthropic excluded them from the mean. The $0.71 USD figure therefore doesn't describe a client that fires each keep-alive once and ignores a refusal.